A real-estate platform has finished its setup: an agent that drafts property listings exists, and so does the cloud environment it will run in. What the .NET developer lacks is the step that puts the two to work when a broker clicks "Draft listing."

In Claude Managed Agents (beta), that step is starting a session. A session names its agent and its environment by ID, so neither definition is repeated. In the Anthropic C# SDK the call is `client.Beta.Sessions.Create`:

```csharp
using Anthropic.Models.Beta.Sessions;

var session = await client.Beta.Sessions.Create(new()
{
    Agent = agent.ID,
    EnvironmentID = environment.ID,
    AsyncTools = new BetaManagedAgentsSessionAsyncToolsEnabledParams(),
});
```

`Agent` takes the agent's ID and `EnvironmentID` takes the environment's ID, both stored during setup. Setting `AsyncTools` to a `BetaManagedAgentsSessionAsyncToolsEnabledParams` enables async tools for the session. The returned `session.ID` is what later calls use to stream and send events.